The logs of a ski-conditions app show 6,000 attempts by Claude to look something up online in January, and 200 of them ended in errors. The developer multiplied all 6,000 by a per-lookup price and called that the month's cost. The estimate is wrong in two directions.

These lookups use the web search tool. On the Claude API it costs $10 USD per 1,000 searches, and a search that fails with an error is not billed. Only 5,800 searches are chargeable, so the fee comes to $58 and not $60.

That fee is one of two parts. Content generated by the searches is also billed at the model's standard token costs, because web search usage is charged in addition to token usage. A full estimate adds those token costs to the $58.